**Q: I hand-wrote an interface for the Agent tool's structured result because I believed the Claude Agent SDK for TypeScript didn't ship one. Is that still the case?**

No, a published type exists. In version 0.3.207 of the TypeScript SDK, the Agent tool's structured result got its own SDK type, `AgentToolCompletedOutput`, and the release stated that it matches the emitted object exactly. If your project is on 0.3.207 or later, you can drop the hand-written interface and annotate the structured result with `AgentToolCompletedOutput`, which leaves you with one less definition to keep aligned with what the Agent tool emits.